A front-end developer in Lyon works with Claude Code inside VS Code. Two things bother him: asking about his usage returns only a line of text with the session's cost, and voice dictation ignores the language that he configured for Claude Code.

Claude Code 2.1.120 (April 28, 2026) changed both behaviors in the VS Code extension. Typing `/usage` opened the native Account & Usage dialog in place of the plain-text session cost. Voice dictation began to respect the `language` setting in `~/.claude/settings.json`.

After moving to 2.1.120 or later, he can type `/usage` in the extension to see the dialog. For dictation, he should open `~/.claude/settings.json` and check that `language` holds the language he speaks. Both changes were listed specifically for VS Code.